**Should my tool dispatcher run when schema enforcement fails?**

*Our Claude API dispatcher executes tools from whatever comes back, and I figured that was harmless as long as the request didn't throw. Today I logged a `stop_reason` of `schema_enforcement_failed`. Fine to keep dispatching?*

No. `stop_reason: "schema_enforcement_failed"` tells you that the model's output never matched the schema you supplied. The correct handling has two parts: throw the output away, and run no tools. Because this value arrives in the response's `stop_reason` field, your code has to inspect that field before dispatching anything. In TypeScript:

```typescript
if (response.stop_reason === "schema_enforcement_failed") {
  // Discard the output and run no tools
  return;
}
```

The value that does call for executing a tool is `tool_use`, which means Claude wants a tool called.